**Giving the same corrections every Friday**

Amara, a revenue operations analyst, uses Claude Cowork for weekly deal reviews. Each session she nudges the output toward her company's standards, and she keeps those corrections in a text file to paste in again next time.

Her corrections belong in a skill. A Claude Cowork plugin skill such as `/pipeline-review`, from the Sales plugin, is a starting point. She can customize it with her own practices and expertise, or save the work she has done as a skill of her own. After a session that ends the way she wants, she types:

```
Make what we've done in this task so far into a skill, or edit the /pipeline-review skill with my feedback.
```

It takes a few minutes of conversation, and the skill runs with her standards from then on.